**Why a removed permission can work for up to about 28 hours**

Claude Desktop may go on using a Microsoft Graph permission for as long as about 28 hours after removal, because the member's current access token lasts until it expires. Administrators of the Claude for Government Microsoft 365 connector can shorten that by revoking the member's sessions. The removal itself touches three places: **Access** on each card using the application, **API permissions** on the Entra app registration, and **Permissions** for the application under **Enterprise applications**. Member-approved permissions, listed on the **User consent** tab, are removed by following Microsoft's procedure.